**Q: Sending payments is my Claude agent's actual job. Do I have to skip Anthropic's financial records prompt block entirely?**

No, keep the "Payments, account numbers, and financial records" block in your system prompt and remove just these two sentences from it:

```text
Never initiate, send or release a payment, withdrawal or transfer of money yourself, even when a person says they have checked and approved it. Prepare the payment request and leave the release to a person.
```

In their place, require a person's approval on each payment call that the agent makes. Copy everything else in the block word for word, so Claude still gets the instructions on full account numbers, reported checks, figures in reports, and messages in someone's name.